**Q: What does it mean for a Claude Enterprise plugin version to "wait," and which versions can end up that way?**

A waiting version is stored while the served version, the one members get, stays the same. What it waits for is its content scan.

With content scanning on, this might happen to an unpinned organization-owned plugin when the version was saved in claude.ai or stored by a Git synchronization. The wait isn't guaranteed: if the version doesn't wait, it is served at once.

Two other cases exist. On a member-owned plugin, a version from claude.ai or from a Git synchronization can wait in the same way. On a pinned plugin, a version saved in claude.ai can wait too. During a wait, the Plugins API shows different values for `latest_version_id` and `served_version_id`.